**Q: Since the December update, new Claude Desktop sessions on Amazon Bedrock start on `eu.` model IDs instead of `global.`. Why, and does it cost more?**

It does cost more. Claude Desktop v18.19841.1 (2026-12-01) changed this for third-party (3P) deployments on Amazon Bedrock that use an API key or credential helper and have no `inferenceModels`. In that setup, new sessions with no saved model start on a geographic profile, such as `eu.`, where AWS lists one. AWS charges more for the geographic profile, and it falls under a separate quota.

To keep `global.`, list `global.` IDs in `inferenceModels`.